**What effort a Claude Code session starts at when you set nothing**

An unconfigured Claude Code session starts at `medium`, `high` or `xhigh` reasoning effort, depending on the model. `xhigh` belongs to a single model, Opus 4.7. `medium` is the starting level on Haiku 5.5, Fable 5.2, Sonnet 5.5 and later, and Opus 5.5 and later. The remaining effort-capable models, such as Opus 4.6 and Sonnet 4.6, begin at `high`. These values are the models' default effort. An organization can replace it for its organization default model by setting a default level of its own.